Work on a platform engineer's team often sits idle after approval because nobody remembers to start the next step. She wants to know which event should set off which activity. Anthropic's AI-native SDLC playbook, a guide to the software development lifecycle (SDLC), has each stage end by committing an artifact, and that commit initiates the next stage. It lists four triggers:

- An accepted `intent.md` triggers the requirements and design pass.
- An approved `spec.md` triggers plan mode.
- A merged PR (pull request) triggers the pipeline.
- A breached control band in production writes the next `intent.md`.

The last trigger restarts the sequence, so the loop continues. This automated handover is meant to address the manual, clunky handoffs of the traditional lifecycle. The playbook has teams prompt each step by hand first, with automatic firing as the end state.